Classmethod had several plans for Claude Code at the time of Anthropic's customer story. The Japanese cloud integrator intended to extend its use to development-adjacent tasks such as library updates and detailed design generation, and to explore sub-agents functionality for greater automation. On the technical side, it planned infrastructure integration for automatic Cloud Run Functions upgrades and improved UI implementation that adheres to design systems.